**`/healthz` as a readiness probe**

`/healthz` is the Claude apps gateway's liveness endpoint. You can point the readiness probe at it instead of setting a readiness grace period with `store.readiness_grace_seconds`, and replicas will also keep passing the probe through a Postgres outage. The drawback is that `/healthz` never reports not-ready. A replica whose Postgres connection doesn't recover keeps passing too.